**Interrupting closes the workflow run, right?** *I interrupted a Claude Managed Agents (beta) session in the middle of a dynamic workflow, so I removed that run from my tracking set and marked the task finished.*

Put it back. A workflow run that your interrupt paused is still open, and the session's work isn't done while it's paused. A run stays open from its `workflow_run.created` event until its `workflow_run.status_ended` event, so remove it from your set only when the second one arrives.

The session's status can mislead you here, because a paused run doesn't keep the session `running`. You may see `session.status_idle` with the paused run outstanding. To stop a run's threads, ask the agent to stop the run.